The Commit Commands Plugin is a Claude Code plugin kept in the `plugins/commit-commands` folder of Anthropic's claude-plugins-official repository on GitHub. It automates common git operations through three slash commands: `/commit`, `/commit-push-pr` and `/clean_gone`. Its README describes the goal as reducing context switching and manual command execution, so that a developer types one slash command in place of several git commands.